A help-centre writer at a landscaping-quote software company drafts a short article for contractors: questions about review items go to Anthropic's public question-and-answer page. The company offers Enterprise Frontier Safeguards (EFS) to these contractors, and some of them hold their own storage bucket.

The article points the wrong way for two reasons. The Enterprise Frontier Safeguards FAQ doesn't cover a company that gets EFS through a platform, which is how every one of these contractors gets it. And the platform stays its customers' contact for Safety Cases, whoever holds the bucket.

A contractor with its own bucket reviews its own Safety Cases, and the software company can't respond to those cases. That limit doesn't change who the contractor contacts, so the corrected article names the software company's own team.